Six contract areas receive paired checklists of "key elements to review" and "common issues" in Anthropic's contract review guidance for Claude. They are governing law and dispute resolution, term and termination, data protection, intellectual property, indemnification, and limitation of liability. These checklists support the clause-by-clause analysis step of the `/review-contract` skill, which ships in the legal plugin inside the knowledge-work-plugins repository on GitHub and is aimed at in-house legal teams.